**A local linter passed, yet the server said no**

A homemade checker that implements each listed upload rule cannot promise that a plugin will be accepted, since the server performs other checks as well. When a rule is broken, expect `400` (unless the rule names a different outcome), nothing stored, and no `error_code` to branch on. Log the `message`, keeping in mind that it might omit some problems. This behavior covers `POST /v1/organizations/plugins` and `POST /v1/organizations/plugins/{plugin_id}/versions` in the Plugins API, available only to Claude Enterprise organizations.